A developer who wants to run a network diagnostic from JavaScript with the Zoom Probe SDK begins with two lines, an import and a constructor call:

```javascript
import { Prober } from "@zoom/probesdk";
const prober = new Prober();
```

These lines start a worked example shipped with the Zoom plugin, a Claude plugin for planning, building and debugging Zoom integrations. The plugin sits in `partner-built/zoom-plugin` of Anthropic's knowledge-work-plugins repository on GitHub, and within its probe-sdk skill the example is titled Comprehensive Network Diagnostic Pattern.